No clean APIs, an IT backlog that is years long, and exceptions that each demand judgment are the reasons traditional automation gets stuck on procurement and supply chain operations. Disconnected systems add to the problem, as does the fact that every company's stack differs from the next. This diagnosis comes from Anthropic's case study on Duvo, in which co-founder and CPTO Marek Paris says the processes went unautomated because "the work crosses too many systems."